**`z.enum()` in TypeScript Claude Agent SDK tool schemas**

`z.enum()` is the Zod call that limits a custom tool parameter to a fixed list of values. In a unit converter tool, it constrains `unit_type` to `length`, `temperature` or `weight`. Fields without a fixed list use `z.string()` or `z.number()`. Chaining `.describe()` onto any field attaches a description that Claude sees.

```typescript
import { z } from "zod";

const schema = {
  unit_type: z.enum(["length", "temperature", "weight"]).describe("Category of unit"),
  to_unit: z.string().describe("Unit to convert to"),
  value: z.number().describe("Value to convert")
};
```

This object is the third argument to the SDK's `tool()` helper.